**Types defined for workspace rate limits in the Claude API reference**

A developer working with workspace rate limits in the Claude API meets three named definitions in the reference page that documents the List Workspace Rate Limits and Set Workspace Rate Limits endpoints. One is the rate limiter type, with values such as `fast_itpmca`, and it is called `WorkspaceRateLimitType`. The other two are objects, named `WorkspaceRateLimitUpdateValue` and `WorkspaceRateLimitValue`.